Archived dreams do not show up when an application lists a workspace's dreams through the Claude API with default settings. They are filtered out unless the caller explicitly asks for them. The switch for this is the boolean query parameter `include_archived` on the beta List Dreams endpoint, `GET /v1/dreams`: it starts at `false`, and passing `true` brings archived dreams into the response.